A historian has spent two years collecting letters, newspaper clippings and meeting notes about a shipping company. All of it is plain prose. She wants to see who worked with whom and which people were tied to which ports, as a web of connected names instead of a pile of paragraphs. What she wants is a knowledge graph, and her starting material is unstructured text.

Anthropic's claude-cookbooks repository on GitHub has a guide for this job, titled Knowledge Graph Construction with Claude. It teaches how to build knowledge graphs from unstructured text using Claude, which matches her situation: her documents have no tables or fields to import.

To find it, she opens the `anthropics/claude-cookbooks` repository and goes to the `capabilities/knowledge_graph` directory. The main tutorial there is the notebook `guide.ipynb`.